**Q: Our Claude Desktop inference goes through our own provider. If we configure the app from the Enterprise Admin Console, does it still need to reach Anthropic?**

Yes. When Claude Desktop on third-party (3P) gets its configuration from the Enterprise Admin Console, it downloads that configuration from `api.anthropic.com` at every launch, not only the first one. Until the download succeeds, the app can't connect to your organization's inference provider. So a device that can reach your provider but not `api.anthropic.com` won't connect to the provider after launch. Each device does keep some of its last download and applies it until the new download succeeds, but the connection to the inference provider still waits for that download.